**I'm new to purchasing. What does the supplier escape skill do if it turns out a part has just one qualified supplier?**

The `supplier-escape-to-alternate-source` skill, part of Claude for Manufacturing, tells Claude to "flag it loudly." Having a single qualified supplier is itself the finding, and the skill considers it usually more urgent than the sourcing package in which it surfaced. The stakes are simple: if a part has exactly one qualified supplier and that supplier has a quality problem, production stops. The Supply Chain page from the run lists the candidate suppliers with any single-source risk flagged.